Ravi's startup began with one agent and one shared password. Dozens of customer companies are now signing up, and he needs them kept apart, with his team deciding how traffic flows and what it costs.

Tier 3 (Kubernetes) of the Claude Cookbook recipe "Hosting your agent" is built for this. It targets multi-tenant production, regulated environments, and any case that needs full control over networking, isolation and cost.

Moving up does not mean rewriting the agent. The Python Claude Agent SDK container image and HTTP interface stay identical to the Docker and Modal tiers. Only the surrounding machinery is new: an authenticating gateway, pod-per-session routing, a standby pool of pre-warmed pods and egress lockdown. In exchange, Ravi's team operates the cluster, the gateway and Redis. The manifests and gateway live in `hosting/kubernetes/`.